A university lab revives an old essay feedback tool for a new term, and every call fails. The configuration names `claude-3-7-sonnet-20250219`. One colleague just wants the tool working again, and another wants to keep studying that exact model for a paper.

The failures come from a retirement. Claude Sonnet 3.7, the model behind that ID, was retired on February 19, 2026, and all requests to it return an error. Retrying or editing the prompt will not help. For the feedback tool, the recommended upgrade is Claude Sonnet 4.6, so the developer switches the configured model to it. The colleague writing the paper has a different route: researchers can request ongoing access through the External Researcher Access Program, described at `https://support.claude.com/en/articles/9125743-what-is-the-external-researcher-access-program`.